A grayed-out choice between Stable and Latest updates on a Windows PC points to how the app was set up: an older installer was used. The fix is a fresh install from the Claude downloads page. Because a reinstall can endanger data kept on that computer, the user should first save whatever they need. This applies to the Release channel setting in Claude for Windows, the Windows version of Claude Desktop.